`OfAdvisorTool20260301` is the field of `anthropic.BetaToolUnionParam` that adds the beta advisor tool to a Claude API request in the Go SDK. It points to an `anthropic.BetaAdvisorTool20260301Param`, whose `Model` names the advisor. The `Model` on `anthropic.BetaMessageNewParams` names the executor. The advisor must be >= the executor, since invalid pairs return 400.

```go
params := anthropic.BetaMessageNewParams{
    Model:     "claude-sonnet-5-6", // executor
    MaxTokens: 4096,
    Tools: []anthropic.BetaToolUnionParam{
        {OfAdvisorTool20260301: &anthropic.BetaAdvisorTool20260301Param{
            Model: "claude-opus-5-6", // advisor
        }},
    },
    Messages: []anthropic.BetaMessageParam{ /* ... */ },
    Betas:    []anthropic.AnthropicBeta{anthropic.AnthropicBetaAdvisorTool2026_03_01},
}
```